"Your app was blocked at $1,000, but we haven't been charged that much," writes a pharmaceutical company to the team behind a patent-search assistant. The company has negotiated lower rates for Claude and pays for the assistant's usage from its own Claude organization.

Both numbers can be right. In Claude Platform's Linked billing (beta), the spend cap that a customer sets for an app counts token costs and web search fees at list prices, before any negotiated discount. The organization pays at its own rates, so its bill can differ from what the cap counts, and a discounted customer can reach the cap before the bill does.

The team should advise the company to size the cap in list-price terms, including the assistant's web search fees. A member with the Admin or Billing role raises it on the Linked platforms page.